**Zero Data Retention with Claude's most capable models**

Eligible organizations can use Claude's most capable models on the Messages API under Zero Data Retention (ZDR) through an arrangement with two defining traits. Encrypted copies of prompts and responses, termed Sealed Safety Data, go to storage belonging to the organization. Cases flagged by automated safety monitoring are examined by the organization's own people, since Anthropic Human Review stays off at all times. The arrangement is called Enterprise Frontier Safeguards.